**I assumed the audit skill in the Carta Investors plugin was only for auditors. Is that right?**

No. The carta-audit skill in the Carta Investors plugin, which is listed on the Claude marketplace, handles fund audit documents on Carta for either an auditor or a GP (general partner). The listing names the kinds of request that trigger it. One kind is a request to start or set up an audit, with phrases such as "start my audit" or "which funds can I audit". Another is a request to download, export or zip a fund's audit documents. A GP who wants a fund's audit documents zipped is therefore making a request that carta-audit covers, and so is an auditor who is setting up an audit.